A junior helpdesk technician is handed a table of her organization's document labels and told to pull out what the Claude for Office rules need. It has five columns, some rows have an extra ID filled in, and she isn't sure which value counts.

The table comes from this PowerShell command, which lists Microsoft Purview sensitivity labels:

```powershell
Get-Label | Sort-Object Priority | Format-Table Priority, DisplayName, Name, Guid, ParentId
```

For each label that matters, the claude-for-msft-365-install plugin's access-policies command says to note three values. `Guid` is the one that the add-in's `access_policies` statements match, through the `mip_label_guid` identifier type. `DisplayName` is recorded alongside it. `ParentId` shows the label's place in the taxonomy: when it is non-empty, the label is a sublabel.